A platform engineer is writing a small function that generates links for his company's developer portal. Each link should open a new Claude Code cloud session with the task text typed in, two repositories chosen and a particular environment picked, and he needs the exact names to put after the question mark.

The claude.ai/code URL accepts three pre-fill query parameters:

| Parameter | Alias | What it sets |
| :- | :- | :- |
| `prompt` | `q` | Text placed in the input box |
| `repositories` | `repo` | A comma-separated list of `owner/repo` slugs to preselect |
| `environment` | | The environment to preselect, by name or ID |

For two repositories, he joins both `owner/repo` slugs with a comma in a single `repositories` value. Either the environment's name or its ID works for `environment`. Every value has to be URL-encoded.